The top-level `system` parameter of `client.messages.create` is one of two places where the Claude API takes system-level instructions. The other is a `{role: "system", ...}` entry appended to `messages`, meant for operator instructions that arrive after a conversation has started, and it is accepted only by models that support mid-conversation system messages. That appended entry has position rules. It must follow a user message, or an `assistant` message that ends in server-tool use. It must be the last entry or be followed by an `assistant` turn. It can never be `messages[0]`. In the TypeScript SDK, both forms go through the same method.